SEP-1024, a Final Model Context Protocol (MCP) proposal created 2025-07-22, lists three mitigations for its residual risks, meaning the risks that remain after a client adds the required consent dialog to one-click local server installation. The first is clear warning language in consent dialogs. The second is a recommendation for additional security layers, with sandboxing and signatures named. The third is ongoing security research and community awareness. SEP-1024 is kept as a historical record, so the current MCP specification should be consulted for authoritative requirements.